A trivia-night host app runs a tiny classifier before each call. Questions about current events get online lookup; questions about history do not. The developer cached a long system prompt of house rules and scoring instructions, yet the hit rate rises and falls with the mix of questions.

The classifier is toggling the web search tool. On the Claude API, enabling or disabling web search invalidates the system and messages caches, so each switch discards the cached house rules along with the game history. Prompt caching needs that prefix to stay the same between requests.

Drop the per-question switch and keep web search in one state for a whole game. There is a second reason on models with preserved thinking: adding web search invalidates the thinking blocks after the edit, and a request that returns them can get a 400 error. Changing tools by appending a message avoids that error.